**`Mcp-Session-Id` and resuming state**

`Mcp-Session-Id` is the header that identified a Model Context Protocol (MCP) session, and SEP-2567 (created 2026-03-11) removes it. Resuming session-based state depended on the client persisting that value and resending it out of band, apart from the conversation itself. The proposal notes that almost no clients do this. Explicit state handles, which sit in the chat transcript as part of tool results, give resumption behavior that is consistent across clients.